**`Federation.Issuers.Get`, `Update` and `Archive` (Anthropic Go SDK, beta)**

`Get`, `Update` and `Archive` on `client.Beta.Organization.Federation.Issuers` act on one federation issuer. Each beta method in the Anthropic Go SDK takes a `federationIssuerID` plus its own params struct and returns `*anthropic.BetaFederationIssuer`. `Get` calls GET and `Update` calls POST on /v1/organizations/federation_issuers/{federation_issuer_id}, and `Archive` calls POST on /v1/organizations/federation_issuers/{federation_issuer_id}/archive.

```go
client.Beta.Organization.Federation.Issuers.Get(ctx context.Context, federationIssuerID string, query anthropic.BetaOrganizationFederationIssuerGetParams) (*anthropic.BetaFederationIssuer, error)
client.Beta.Organization.Federation.Issuers.Update(ctx context.Context, federationIssuerID string, params anthropic.BetaOrganizationFederationIssuerUpdateParams) (*anthropic.BetaFederationIssuer, error)
client.Beta.Organization.Federation.Issuers.Archive(ctx context.Context, federationIssuerID string, body anthropic.BetaOrganizationFederationIssuerArchiveParams) (*anthropic.BetaFederationIssuer, error)
```